**Briefing: OpenTelemetry tracing on the Claude Platform**

*What was announced.* Anthropic announced in its changelog, under the title "OpenTelemetry for the Claude Platform is generally available," that OpenTelemetry tracing had reached general availability on the Claude Platform.

*Where it applies.* The announcement covers the Claude Platform and names two offerings as included: Claude Platform on AWS and Claude Models on Google Cloud (Anthropic managed).

*What it is for.* OpenTelemetry for the Claude Platform lets developers trace Claude requests in their observability platform, meaning the tool in which they view traces of their software's activity. Anthropic stated the purpose this way: "so you can trace Claude requests in the observability platform you already use."

*What can be observed.* Anthropic listed three things that users can do with the generally available release:

1. Trace requests made to the Message Batches API.
2. Follow tool use into their own MCP (Model Context Protocol) servers.
3. Track token usage and errors by end user.

Each of the three items concerns a different subject. The first concerns a type of request, namely batch requests. The second concerns the path of a tool call, which users can follow into their MCP servers. The third concerns two measurements, token usage and errors, and the way they can be tracked, which is by end user.